Bruce Sharpe, Chief Product Officer at the customer experience provider Humach, envisions AI-powered digital workers that handle complex tasks based on natural language requests. In his view, this would eliminate the need for elaborate, predefined workflows. In the Claude case study on Humach, he explains the idea this way: "Think of it as an individual persona that you can send information or requests to, and it does it on your behalf."